**Our company is on Claude Enterprise. Everyone here can use Claude Code cloud sessions, right?**

Not necessarily. A cloud session is Claude Code running on cloud infrastructure rather than on your machine, and on Enterprise it is available only to users who hold a seat that includes Claude Code. Being part of an Enterprise organization isn't enough on its own, so check what your particular seat covers. The other plans with access to Claude Code cloud sessions are Pro, Max, Ultra, and Team. If a colleague on Enterprise can start cloud sessions and you can't, the type of seat each of you has is one thing to compare.